The `anthropic-java-core` jar is the file to search for an unknown class name in the Anthropic Java SDK, the Java library for the Claude API. `jar tf` lists what the jar contains, and piping that list into `grep -i` narrows it to entries matching a term. For a class or a builder method name, `javap` with `-classpath` set to the jar is the other lookup. Both are fast enough for locating names.

```
jar tf <anthropic-java-core jar> | grep -i <term>
javap -classpath <jar> com.anthropic.models....
```